Samir, a DevOps engineer, is assembling one configuration file from several Zoom example projects, and the setting names refuse to line up. He has not made a mistake. The Rivet SDK skill in the partner-built Zoom plugin for Claude notes that environment variable naming is inconsistent across the Zoom Rivet sample repositories. It cites three styles: names matching `StS_*`, the name `WEBHOOK_SECRET_TOKEN`, and per-module keys.

Because the samples disagree, the skill standardizes the names in its own reference file, `environment-variables.md`. Samir's route is to take that file as his naming list and translate each sample's variables to it when he borrows code, so that the names in his configuration match the names his code reads. This fits the skill's broader advice to use the Rivet samples as patterns and not as a strict source of truth.